**Secret replacement by credential type: `oauth2_authorization_code` and `mcp_oauth`**

`oauth2_authorization_code` credentials in Claude Tag can have their secret replaced by a sign-in or by automatic renewal. Either way, the Activity Feed records `ccr_agent_proxy_credential_rotated` without a Bundle ID, and the credential's `id` doesn't change. `mcp_oauth` credentials are handled differently: for a sign-in, the feed records the creation of one credential and the deletion of another. Events are recorded while the Compliance API is on. The Claude Tag API is a beta for Claude Enterprise organizations only.